**Nodes without gVisor or Kata support: is an install still possible?**

Yes, with a security trade-off. Self-hosted Claude Managed Agents runs an agent's shell and file tools in sandbox pods, and on Amazon EKS, AKS, or a generic Kubernetes cluster those pods can still run when the nodes can't run gVisor or Kata. Each sandbox then uses its node's kernel in common with the node, which weakens its isolation. This fallback is running the sandboxes under `runc`.